**Which check wins: an active session on my product, or `idp_hint=claude` on the connector request?**

The session check comes first. When Claude's authorization request reaches your connector's authorization server during sign-up with Claude (beta), you use the first case that fits, and the case of a person already logged in to your product sits ahead of the `idp_hint=claude` case. For such a person, you can go directly to your permission screen, the page where they allow Claude to access their account. You are also free to treat them as logged out, in which case the remaining cases apply. If you do that and they sign in as someone else, don't store the returned `sub` on the account that the browser was already logged in to.